Recordings reach a transcription tool from different places: some sit in cloud storage, some are files at hand, and some are calls that have not yet been captured. For cloud storage, Claude can be handed a Google Drive or Dropbox link. For a file, there is an upload box in the chat. For a call on Zoom, Google Meet, Teams or Webex, a bot can be sent to record it. All three options belong to the Scriptivox plugin in the Claude marketplace.